makebox-ghl is one of the skills bundled in MakeBox for GoHighLevel, the Claude marketplace plugin that connects the GoHighLevel CRM to Claude. Its job is to set up and use the MakeBox GoHighLevel MCP connection. Before live tools are used, the skill identifies three things: the selected location, the subscription and the relevant CRM task.